Marta's warehouse agent has tools that read stock levels and one tool that places purchase orders. She wants Claude to loop over hundreds of stock lookups in a script, but she does not want that script ordering pallets again and again.

Programmatic Tool Calling (PTC), used through the Claude API's beta messages API, is enabled tool by tool. It lets Claude write code that calls tools in the code execution environment. A tool becomes callable there when its definition includes the `allowed_callers` field, and only tools that are safe for programmatic or repeated execution should be opted in.

In Python, Marta marks only her list of lookup tool definitions, with the caller value from the Claude Cookbook tutorial of November 24, 2025:

```python
for tool in lookup_tools:
    tool["allowed_callers"] = ["code_execution_20250825"]
```

The ordering tool gets no such field, so it stays model-only.